# Decision guide: Admin API tunnel token endpoint or `/v1/tunnels`?

Reveal Tunnel Token is the Claude Admin API endpoint that returns an MCP tunnel's current connection token, at `POST /v1/organizations/tunnels/{tunnel_id}/reveal_token`. It is deprecated. `/v1/tunnels` on the Claude API supersedes it, and the older endpoint will be removed once a migration window ends. Which one to call depends on whether the integration already exists.

| | Deprecated endpoint | Replacement |
|---|---|---|
| API | Admin API | Claude API |
| Path | `/v1/organizations/tunnels/{tunnel_id}/reveal_token` | `/v1/tunnels` |
| `anthropic-beta` header | `mcp-tunnels-2026-05-19` | `mcp-tunnels-2026-06-22` |
| Scope (the permission that the credential carries) | `org:manage_tunnels` | `workspace:manage_tunnels` |
| Intended for | Existing integrations, during the migration window | New integrations |

**If you are starting a new integration,** build on `/v1/tunnels`. Send `anthropic-beta: mcp-tunnels-2026-06-22` and authenticate with a WIF token that carries the `workspace:manage_tunnels` scope.

**If your integration already calls the Admin API endpoint,** it does not break today. It continues to work with the `mcp-tunnels-2026-05-19` beta header and the `org:manage_tunnels` scope. That allowance lasts only for the migration window, after which the endpoint is removed, so the move to `/v1/tunnels` needs a place in your plans.

**When you migrate,** treat the path, the beta header and the credential as one change. The path moves to `/v1/tunnels`, the header value moves from the `2026-05-19` version to the `2026-06-22` version, and the scope moves from `org:manage_tunnels` to `workspace:manage_tunnels` on a WIF token.